After leads are loaded into an Apollo.io outreach sequence, the user gets a record of the outcome: which sequence was loaded, how many contacts were added, which email address is sending and how many credits were used. A second table lists each enrolled contact's name, title, company and email. Claude is told to display this summary in step seven, Confirm Enrollment, of the partner-built Apollo plugin's `sequence-load` skill.